**Decision guide: should an EFS platform on Google Cloud bring its own key?**

Enterprise Frontier Safeguards (EFS), a beta feature that Google Cloud labels Preview, lets a platform serving Claude to end customers keep retained data in its own Cloud Storage bucket. With the bucket's `contents` set to `records_transcripts_cases`, it holds records (encrypted copies of prompts and responses), Safety Cases, and readable text copies of flagged prompts and responses. Adding a customer-managed encryption key (CMEK) is a choice, and four questions settle it.

**What does the key give you?** It gives you a switch. When you disable the key, access to the encrypted records is cut off.

**What does using that switch cost?** Your end customers' requests stop too. Disabling the key is therefore a service interruption as well as an access cutoff.

**What stays outside its reach?** Safety Cases and the readable text copies are not protected by your key. The bucket's own encryption covers them.

**How many keys do you need?** One Cloud KMS key can serve several EFS regions, so a separate key per region is unnecessary. Create a key ring with `gcloud kms keyrings create` in a location that suits your data residency rules, then make an HSM-protected encryption key:

```bash
gcloud kms keys create KEY \
  --project=KEY_PROJECT_ID --keyring=KEY_RING --location=LOCATION \
  --purpose=encryption --protection-level=hsm
```

The decision shows up later in the data controls API, which tells Anthropic what storage to use. Its update call always takes the number of the project that calls Claude, plus each region's bucket name and project number as Terraform outputs them. With a key, you also list a key ID for each region under `cmek`. Without one, omit the `cmek` settings entirely.